A freelance grant writer opens a new conversation with Claude each morning and finds herself explaining the same background again: which foundations she is applying to, what was settled last week, which drafts are finished. She already keeps her work in Notion and wonders whether something could carry that context from one session to the next.

Notion Memory addresses this kind of problem. It is a plugin listed in the Claude marketplace, and its listing describes it as "Long-term memory for Claude across sessions via Notion". The memory is meant to outlast a single session, and Notion is the means by which it does so, which suits someone whose notes are already there. To get it, she opens the plugin's page at https://claude.com/marketplace/plugins/notion-memory and selects "Add to Claude", a link that opens in a new tab.